Tool calls tied to a declined request can show up in two forms in the Claude TypeScript SDK's streaming beta tool runner, and neither should execute. One is a call interrupted midway through its input on the refused turn itself. The other is a call from the refused model that remains in the message after a fallback, even though the turn looks like an ordinary ending. The loop leaves on `stop_reason === "refusal"` for the first, and on `end_turn` combined with a `tool_use` block for the second.